How much of an old eval for a Claude application survives depends on what an audit of its cases, runner and grader finds and on whether the owner trusts it. Full trust from both sides preserves inputs and grading, partial trust preserves the inputs and leads to rebuilt grading, and no trust demotes the set to one source among several. Having an eval already does not remove the need to identify realistic input sources. `/claude-api build-eval` runs this audit before deciding on reuse.